Each time a member sends a file exported from a Claude artifact to a partner application, exactly one entry is written, in the organization of the artifact's owner, and its actor is the member who sent it. The entry exists even if the partner never fetched the file. It leaves out the file name, the file contents and the import on the partner's side. In the Compliance API feed at `GET /v1/compliance/activities`, this entry has the type `claude_artifact_sent_to_partner`.